A school counsellor who spent years dealing with the fallout of teenagers' online accounts asks whether schools are about to repeat that mistake with chatbots. Adam Webster, architect of RileyBot (a Claude-powered learning assistant for K-12 students) and Director of Digital Transformation at Caterham School, drew the same comparison. "With social media, the horse was out of the gates by the time schools got to it, and there still isn't a safe version for students," he said. He sees AI differently: "we have an opportunity to be first and create a safe version." His reasoning is that students will use AI tools anyway, so the useful step is to give them a resource for responsible use, which is the role he describes for RileyBot.